Partway through a case, a model saves a JSON summary, and the reviewer of the Claude API skill's hillclimb report should find it directly beneath the message from that step. Any artifact created or used at a particular point, generated plots included, is handled the same way: it is listed on the transcript entry concerned and drawn under that entry's content. In the hillclimb state schema (v2), the place for it is the optional `attachments` array of the `Turn`.